A grants officer reading a draft protocol sees an enrollment figure and asks whether it is final and what backs it up. When the draft comes from the clinical-trial-protocol skill in Anthropic's anthropics/healthcare repository, the last paragraph of Section 9.2 (Sample Size Determination) answers both questions.

That paragraph cites the similar trials that informed the assumptions, each by NCT number and citation. It names the software used for the calculation, with nQuery, PASS, R and SAS PROC POWER given as examples. It also carries this disclaimer: "Sample size calculations are preliminary and subject to biostatistician review and validation prior to study initiation. Final sample size may be adjusted based on updated assumptions or regulatory feedback." The figure in front of the grants officer is therefore preliminary, and a biostatistician still has to review and validate it before the study starts.